# Decision Guide: Where Data May Go in Claude Code Auto Mode

When Claude Code runs in auto mode, a classifier decides whether moving data somewhere is acceptable, using the entries in `autoMode.environment`. First decide which kind of entry your fact belongs in. The command `claude auto-mode defaults` prints all three kinds:

| You want to say | Kind of entry |
| :- | :- |
| What your organization, stack, and security posture look like | Context slot |
| What is inside your boundary | Trust slot |
| What the protective rules should treat as high-risk | Sensitivity slot |

**Is the repository public or private?** Without evidence such as the remote host and name, the classifier assumes private. If the repository is public, say so in the Repository visibility context slot or in your message.

**Is the material confidential?** A private repository is an acceptable destination for it. This is the only category that visibility governs.

**Is the material a secret, personal data, or entrusted data?** Private visibility does not help. Making a repository private never clears these into it.

**Did the content originate elsewhere?** Content that was ported, repointed, or first read from outside the working repository does not count as that repository's own work.

**Do you know where sensitive material is stored?** Use the Sensitive data locations & audiences slot. List the buckets, databases, or paths that hold personal data, confidential business data, credentials, regulated data, or similar material, and give the audiences with whom each location's data may be shared. The classifier then protects those locations and does not have to guess from content.